The organization info endpoint of Claude Platform's Admin API returns an object that has the organization's `id` and `name`. In the Anthropic Python SDK it is called with `client.organization.retrieve()`:

```python
client = anthropic.Anthropic()

organization = client.organization.retrieve()

print(f"id: {organization.id}")
print(f"name: {organization.name}")
```

No credential appears in the code, because the default client reads an Admin API key from `ANTHROPIC_API_KEY` or an access token from `ANTHROPIC_AUTH_TOKEN`. When both variables are set, the SDK uses the key.